**Q: Does computer use on the Claude API force me to host the desktop environment myself?**

No, self-hosting is one of two options. The computer use tool can be client-side or server-side. In the self-hosted, client-side form, you run the environment. In the server-side form, Anthropic hosts it.

The tool's purpose is the same either way: it is for tasks where Claude needs to interact with GUIs (graphical user interfaces), web apps or other visual interfaces. Claude takes screenshots to see the interface and issues mouse and keyboard commands to operate it. That dual placement sets computer use apart from bash, text editor and memory, which are client-side, and from code execution, web search and web fetch, which are server-side.